Every Monday, Dele exports his company's help articles to a file and copies it into his agent's folder so that the search results stay current. The agent comes from the Claude Agent SDK workshop, where the Python `search_knowledge_base` tool loads `knowledge_base.json` with `_load(...)` and matches article titles.

He can drop the export by backing the `@tool` handler with a real HTTP API. The decorator and signature stay, and the body becomes a request:

```python
import httpx

@tool(
    "search_knowledge_base",
    "Search the internal knowledge base for articles matching a query.",
    {"query": str},
)
async def search_knowledge_base(args: dict) -> dict:
    query = args.get("query", "")
    async with httpx.AsyncClient() as client:
        resp = await client.get(
            "https://your-kb.example.com/api/search",
            params={"q": query},
            headers={"Authorization": f"Bearer {os.environ['KB_API_KEY']}"},
        )
        results = resp.json()
    return _text_result(format_results(results))
```

The query travels as the `q` parameter, and the key from the `KB_API_KEY` environment variable is sent as a bearer token. Dele substitutes his own service's address for the example URL.